A quality engineer at a machine shop suspects that a batch of bar stock caused a run of oversize parts. The evidence fits a worn fixture just as well, yet she wants purchasing to lean on the steel vendor today.

The `root-cause-capa` skill in Anthropic's Claude for Manufacturing plugin (in the `anthropics/claude-plugins-official` repository) tells Claude to wait. It emits a supplier-caused flag only when the leading candidate root cause points at purchased material. That flag follows the contract in `shared/contracts/supplier-caused-flag.md` and triggers Chain 5, the sequence that leads into sourcing.

A tie for first place does not raise it. Claude is instructed to state the tie, name the cheapest test that would separate the steel from the fixture, and hold the flag until that test runs. The skill's reason is that "a supplier claim is commercially serious, and a tie is not a lead."